# Worked example: planning a path through an MCP course on Claude Academy

Priya, a developer, wants to study the Model Context Protocol (MCP) and has enrolled in Claude Academy's "Model Context Protocol: Advanced Topics". She has finished the lesson called "Sampling" and has a 20-minute gap before a meeting. She works out what fits now and what lies ahead.

**Does the next lesson fit the gap?** It does. "Sampling walkthrough" comes after "Sampling" and is listed at about 15 minutes, which leaves her around five minutes to spare.

**How far along will she be?** The walkthrough is the second of the course's 11 lessons, so nine lessons remain once she completes it. The one waiting next is "Log and progress notifications". She is still inside "Core MCP features", the first of three course sections. "Transports and communication" and "Assessment and next steps" come after it.

**Where will she meet the transports?** Priya is curious about how the course splits its attention between MCP transports. It teaches two of them. One lesson, "The STDIO transport", covers STDIO. StreamableHTTP takes three lessons, and one of the three, "State and the StreamableHTTP transport", deals with state. She therefore writes down four transport lessons in her plan, three of them on StreamableHTTP.

**What is at the end?** Her plan finishes with "Assessment on MCP concepts", the quiz that concludes the course under "Assessment and next steps". The course offers a completion badge as well.